Getting `unauthorized_client` from the revocation endpoint, in the beta for signing in with Claude, means that a public client (one without a client assertion) included `user_profile_id` or `connection_id` in its request. Neither value fits a sign-in, since sign-ins lack a user profile and their token responses omit `connection_id`. Remove those fields and limit the public client's request to two parameters, `client_id` and `token`. Any app that revokes a sign-in with Claude identifies what to revoke through `token`.